The connection pool of an `Anthropic::Client` in the Anthropic Ruby SDK lends HTTP connections to requests. When every available connection is checked out, further requests wait until one becomes available. Time spent in that queue counts toward the request timeout, so a waiting request is already using up its allowance.

```ruby
anthropic = Anthropic::Client.new(
  timeout: 20 # seconds; queue time counts toward this
)
```